**`fallbacks` on a Claude message thread: set it once at creation like `system`, or repeat it?**

Repeat it, or don't use it at all. When you combine server-side fallback with a message thread (the beta Claude API feature, header `message-threads-2026-08-12`, where continue requests send only new messages), the `fallbacks` field must appear on every request of the thread or on none of them. That differs from `system` and `tools`, which you send on the create request only. If your create request includes `fallbacks`, include it on each continue request too. If the create request leaves it out, leave it out of the continue requests as well. Decide before the create request which way the thread will go.